A `PreToolUse` hook placed in Claude Code managed settings runs ahead of any mod's `tool.call` hook. Mods are plugins that run code inside Claude Code, and they can rewrite tool calls. If the managed hook blocks a call, no mod's `tool.call` hook runs for it. If the call is allowed through and a mod then rewrites it, Claude Code runs the managed hooks a second time on the rewritten version, so by default they can still block it.